**My older Go code used one shared struct for every Claude Managed Agents tool override. What replaces it, and what are the field names?**

In the Go SDK, an entry in the `configs` list of the `agent_toolset_20260401` toolset is a union value. You create a `BetaManagedAgentsAgentToolConfigParamsUnion` and fill the arm for the tool in question with a pointer to that tool's own params type. For `web_fetch`, with the tool's settings in place of the dots:

```go
BetaManagedAgentsAgentToolConfigParamsUnion{OfWebFetch: &anthropic.BetaManagedAgentsWebFetchToolConfigParams{...}}
```

The union has eight arms, one for each built-in tool: `OfBash`, `OfRead`, `OfWrite`, `OfEdit`, `OfGlob`, `OfGrep`, `OfWebFetch` and `OfWebSearch`. Any place where your code built entries from a single shared config type needs rewriting in this form.